An administrator of a Claude for Teachers organization would like Claude Code sessions to call an internal scheduling API without being handed its key, and asks whether a proxy in the organization's own network could add the key.

The self-hosted Agent Proxy (public beta) does that job, but this organization can't use it. The proxy isn't available to organizations with FERPA settings, which Claude for Teachers organizations have. It is equally unavailable to organizations with HIPAA enabled or with customer-managed encryption keys (CMEK).

Existing agreements don't extend to it either: Zero Data Retention, BAA, and CMEK agreements don't cover the self-hosted Agent Proxy. The availability limits of self-hosted environments apply as well, including for Zero Data Retention. Any administrator planning a rollout should check the organization's compliance settings against these limits before setting the proxy up.